A 3D-print farm is moving its job-scheduling agent onto sandboxes that run on the farm's own machines. The existing rule is simple: if the agent says it needs something, answer it and keep listening. The developer wonders whether the rule survives the move.

On Claude Managed Agents, "needs something" is a `session.status_idle` event with `stop_reason.type` `requires_action`. The client supplies what is awaited, either a `user.tool_confirmation` for a call that needs approval or a `user.custom_tool_result` for a tool the client runs, and it stays in the stream loop.

A self-hosted sandbox adds one check: confirm that a call is really pending. A `requires_action` idle with nothing to answer means the worker failed its claimed work item, typically through a memory-store mount error logged only on the worker host. The client should surface that, and after the host is fixed, `user.interrupt` re-queues the work.